**Saving a half-written wine list**

A restaurant-menu tool was describing a long wine list when the turn paused. Its attempt to continue on the Claude API message thread came back with an `error_code` starting with `thread_`, and the developer assumed the finished descriptions were lost.

With Resumable Messages (beta), the turn can still be resumed from the full conversation, either in a new thread or with no `thread` at all. Follow the message thread error table for the code, and when resuming this way include:

- `system` and `tools`, which a normal continue request omits
- the earlier turns
- the complete blocks from the paused turn
- the same resumption token
- the same beta headers, `message-threads-2026-08-12` and `resumption-2026-10-08`

A new thread isn't a chance to rework the request. The limit on which fields can change when resuming applies there too.